**Q: With Claude's computer toolset, must I send back a fresh screenshot after every single click and keystroke? That's a lot of images.**

No. With `computer_toolset_20260801` on the Claude API, only two member tools need an image in their result: `screenshot` and `zoom`. For the rest, such as `left_click` or `type`, the text `OK` is enough.

What you do owe is one `tool_result` per call, placed in the next `user` message, and every one of those results must echo `"toolset_name": "computer"`. Suppose a turn contains `left_click`, `type` and `screenshot` calls. Your next `user` message then holds three `tool_result` blocks: `OK` for the click, `OK` for the typing, and an image for the screenshot, with `"toolset_name": "computer"` on all three.